Grace runs scheduling systems for a regional bank. She wants a maintenance script that shows which calendar providers are linked to the meeting rooms, kicks off a sync, and removes a provider that is no longer used.

The granular OAuth scopes for this work, meaning the permission strings for each Zoom API endpoint, are in `granular-scopes.md` in the partner-built Zoom plugin of Anthropic's knowledge-work-plugins repository. Its Zoom Rooms Calendar table lists three calendar service endpoints:

| Endpoint | Scope |
|---|---|
| List calendar services | `zoom_rooms:read:list_calendar_services:admin` |
| Start calendar service sync process | `zoom_rooms:update:calendar_service:admin` |
| Delete a calendar service | `zoom_rooms:delete:calendar_service:admin` |

Every Zoom Rooms Calendar endpoint is listed with an `:admin` scope only, so Grace has no `:master` form to choose. Starting the sync uses the `update` action on `calendar_service`.